Two people at a veterinary clinic software company disagree about how to connect Claude to their data. One service, a vaccine schedule lookup, sits on the internet at a fixed address and only offers callable functions. The other runs on the front-desk computer and also holds saved message templates and pet care handouts. Both speak the Model Context Protocol (MCP).

Each service needs a different route. The hosted lookup is a remote server reachable by URL where only tools matter, so it fits the MCP connector, a beta feature of the Messages API. List it in the `mcp_servers` parameter and add a matching `mcp_toolset` to `tools`. No MCP client code is needed.

The front-desk server fits the Anthropic SDK's client-side MCP helpers. Choose them for local servers, MCP prompts, MCP resources, or whenever you want more control over the connection with the base SDK.